The Taokeh connector for Claude requires a Taokeh account, which is held at taokeh.my. It is priced as an add-on at RM29/month, and it is included in the 14-day free trial. Taokeh is accounting software for Malaysian small businesses, and the connector links Claude to one Taokeh company.